**Q: I assumed zero data retention covered every model on the Claude API. Why can't we use Claude Fable 5.1 under it?**

That assumption doesn't hold for Covered Models, a group that includes Claude Fable 5.1. These models require 30-day data retention, so they aren't available under zero data retention (ZDR).

One exception exists: Anthropic may expressly authorize Covered Models under ZDR for a particular organization, for example under Enterprise Frontier Safeguards. If your organization doesn't have that express authorization, you have to turn on data retention before you can call Claude Fable 5.1 or another Covered Model. You do this in the Claude Console, for each Workspace that will use the model, and your organization also needs to have access to the model already.